**Q: We have a huge pile of images and videos, and some are already running as ads. How does Lena by Extuitive help me find things in it?**

Lena's Claude marketplace listing describes a feature called creative intelligence, which indexes every image and video in your library. The index covers files you uploaded as well as creative that is already running in your Meta ad accounts. The listing gives three ways to use it. You can search by what a creative shows or says, you can find look-alikes of a winning creative, or you can filter by visual tags. A sample prompt from the listing for the look-alike search is "Find look-alikes of my best-performing ad."